A developer adapting a deal-summary slide for his firm remembers fetching company logos from a web address in an earlier project and is about to wire in the same approach.

S&P Global's funding-digest skill rules this out. It tells Claude not to use Clearbit (`logo.clearbit.com`), stating that the service is deprecated and consistently fails. The skill also names the obvious substitutes and explains why it avoids them: external logo CDNs such as Brandfetch, logo.dev and Google Favicons require API keys or are blocked by network restrictions.

In their place, the skill generates logos locally in two tiers. The first is the `simple-icons` npm package, which bundles brand icons and needs no network. The second, for companies that package lacks, draws a circle with the company's initial using `sharp`. The developer can follow that local route without a logo service.